**Seeing who is in an RBAC group and adding someone**

Membership of a role-based access control (RBAC) group lives at /v1/organizations/rbac_groups/{rbac_group_id}/members. A GET on that path produces a `SyncPageCursor[BetaRBACGroupMember]` of the group's members, and a POST puts a member in the group and produces a single `BetaRBACGroupMember`. For Python code, the Anthropic SDK provides these as the beta methods `list(rbac_group_id, **params)` and `add(rbac_group_id, **params)` on `client.beta.organization.rbac_groups.members`. The POST method is named `add`, not `create`.

```python
# client: an SDK client; each dict: request parameters
members = client.beta.organization.rbac_groups.members
added = members.add(rbac_group_id, **add_params)     # POST
roster = members.list(rbac_group_id, **list_params)  # GET
```